Somewhere between one turn and the next, a subtitle-translation agent's requests stop matching the cached prefix. The developer's plan is to log every request body and compare them by eye.

Cache diagnostics on the Claude API locates a prompt-cache breaker with no payload logging. Include a `diagnostics` object on every request. On the first request there is nothing to compare against:

```json
"diagnostics": { "previous_message_id": null }
```

On each later request, set `previous_message_id` to the `id` of the previous response. The response carries its own `diagnostics` object, which names where the two requests diverged.

Try this first wherever it is offered. Cache diagnostics is not available on every platform, so check availability, and confirm the current shape in the Cache diagnostics documentation. On platforms without it, diffing request payloads remains the fallback.